`/litigation-legal:matter-workspace list` prints an overview of matters in the litigation-legal plugin of Anthropic's claude-for-legal repository. It enumerates `matters/*/matter.md` and extracts each matter's status from the file's front-matter or first few lines. The resulting table has six columns: Slug, Client, Matter type, Status, Opened and Active. The currently active matter is marked with `*`, and any matters in `_archived/*` appear under a separate "Archived" heading.